# Claude Code plans and providers: questions and answers

**I subscribed to Max 20x. Which plan am I on now?**
Ultra. Max 20x was renamed Ultra, and Max 5x was renamed Max. Your subscription on claude.ai shows which one you hold.

**Does Ultra unlock Claude Code features that Max lacks?**
No. The feature set in Claude Code is the same for both plans. Usage limits and pricing are listed at https://claude.com/pricing.

**Where can I use voice calls, and on which plans?**
Voice calls are offered in Desktop, at claude.ai/code and in mobile cloud sessions. Four plans include them: Pro, Max, Ultra and Team. Enterprise is the only plan without them.

**My company runs Claude Code through Amazon Bedrock. Which plan's features do I get?**
The plan comparison doesn't describe your setup. It covers only people who sign in with a claude.ai account. For a session authenticated through a cloud provider such as Amazon Bedrock, or with an Anthropic Console API key, availability follows the provider instead.

**Will prompt caching behave on Amazon Bedrock as it does elsewhere?**
That depends on the model. Most providers handle prompt caching in Claude Code identically, but Amazon Bedrock supports it differently from one model to the next.

**I sign in on Enterprise, and a feature listed for my plan is turned off. What could cause that?**
One possible cause is the HIPAA configuration. When an Enterprise organization has it applied, some of the features that the plan otherwise includes are disabled.